**Q: Since SSE payloads are just text, I assume everything in a Claude Managed Agents event is a string in the Ruby SDK. Right?**

A: Not for the fields you branch on. Incoming events expose these as Symbols: compare `event.type` with `:"agent.message"`, `event.evaluated_permission` with `:ask`, and `event.stop_reason.type` with `:requires_action`. Testing `event.type` against the string `"agent.message"` is the mistake to avoid, since a Symbol does not equal a string.

Outgoing events go the other way. The hashes you pass to `send_` use plain strings:

```ruby
if event.evaluated_permission == :ask   # received: Symbol
  client.beta.sessions.events.send_(
    session.id,
    events: [{
      type: "user.tool_confirmation",   # sent: String
      tool_use_id: event.id,
      result: "deny"                    # sent: String
    }]
  )
end
```

So use Symbols when reading those fields from the stream and strings when building events to send.